Before a reply goes out to a Shopify customer, someone may ask Claude for a handoff brief, account context, repeat issues or the customer's history. In the Shopify Customer Support by Chatway plugin, those requests go to a skill built for understanding a customer's past interactions, earlier issues and history in Chatway ahead of a response: `chatway-customer-context`.